# What stays fixed and what changes between requests in a Claude agentic loop

An agentic loop sends a series of Messages API requests, running the tools that Claude asks for between them. Sorting the request arguments into constant and changing ones makes the Python loops in Anthropic's tool-using agent tutorial easier to read.

| Argument | Across requests |
|---|---|
| `model="claude-opus-5-6"` | Same on every call |
| `max_tokens=1024` | Same on every call |
| `tools=tools` | Sent every time, including inside the `while` loop |
| `messages=messages` | Same list, longer on each call |
| `tool_choice` | Depends on the ring (the tutorial's name for a stage) |

All calls go through a client made with `anthropic.Anthropic()`.

**`tool_choice`.** Ring 2 has only `create_calendar_event`. It supplies `tool_choice={"type": "auto", "disable_parallel_tool_use": True}` with each request and deals with a single `tool_use` block, Claude's request to run a tool, per response. Ring 3 has two tools, sends no `tool_choice`, and works through all `tool_use` blocks in a response.

**`messages`.** A single-turn program writes this array out afresh for its follow-up request. The loop version appends to one list, which is one of its two changes from single-turn code. The other is the `while` loop that repeats for as long as `stop_reason` is `"tool_use"`.

Each pass grows the list at steps 3 and 4:

1. Find the `tool_use` block or blocks in `response.content`.
2. Run each requested tool.
3. Append `{"role": "assistant", "content": response.content}`.
4. Append a user message containing the `tool_result` blocks, which carry the tool outputs.
5. Call `client.messages.create` again and store the result in `response`.

By step 5 the request holds the whole conversation, from the user's opening message through Claude's earlier turns to the newest tool outputs.